**Where does my bearer API key go when I call the review cases list on Claude Platform on AWS?**

It isn't used in this call. On Claude Platform on AWS, a curl request to List Review Cases (beta compliance API) authenticates with AWS SigV4, meaning the request is signed with your AWS credentials:

```bash
curl https://aws-external-anthropic.$AWS_REGION.api.aws/v1/compliance/review/cases \
    -H 'anthropic-version: 2026-10-21' \
    --aws-sigv4 "aws:amz:$AWS_REGION:aws-external-anthropic" \
    --user "$AWS_ACCESS_KEY_ID:$AWS_SECRET_ACCESS_KEY" \
    -H "x-amz-security-token: $AWS_SESSION_TOKEN" \
    -H "anthropic-workspace-id: $ANTHROPIC_AWS_WORKSPACE_ID"
```

Three pieces handle authentication. `--aws-sigv4` turns on signing with the string `aws:amz:$AWS_REGION:aws-external-anthropic`, `--user` supplies the access key ID and secret access key joined by a colon, and the `x-amz-security-token` header carries the session token.